**After my worker process restarts, it rebuilds each chat's system prompt from config. Same code, so that's harmless, right?**

Only if the result is byte-identical, and you shouldn't count on that. On Claude API models with preserved thinking, such as Claude Fable 5.2 or Claude Haiku 5.5, every `thinking` block has a `signature` that records the `system` prompt, the `tools` and the earlier messages. A rebuilt prompt that differs loses the reasoning (`drop_block`) or fails the request (`error`).

Render the prompt a single time, when the conversation begins, and save those bytes alongside the transcript. Each later request in that conversation loads and sends the saved copy instead of a fresh rendering. That holds through restarts, deploys, template updates and new client versions.